**Q: Everything in my extraction result from Claude is filled in except `prices_by_region`, which is just two braces. No exception, nothing in the logs. Is my prompt bad?**

Look at the field's type before touching the prompt. If `prices_by_region` is a dictionary field, such as `dict[str, float]` in a Python Pydantic model or `z.record()` in a TypeScript Zod schema, the Claude SDKs send it as an object with no keys. With structured outputs it then comes back as `{}`, and no error is raised.

Two fixes are available. When you know the regions in advance, list them as explicit keys. When the regions vary, change the field to an array of `{key, value}` items, one per region, and convert it to a dictionary after parsing.